Halfway through long sessions, a car-repair diagnostics agent on Claude Sonnet 5 loses much of its cache. The developer traces the drop to a cleanup step that clears the model's earlier reasoning once a sensor reading has been handled.

The agent uses the Messages API, where interleaved thinking is on by default as part of adaptive thinking. Interleaved thinking is reasoning between tool calls, and it leaves more thinking blocks sitting between the tool results. Because of that, dropping or clearing one of the blocks invalidates more of the cache.

The developer should count that lost cache as a cost of the cleanup step. Within the tool loop itself, each response goes back whole, thinking blocks included, when the next tool result is returned.